Age, country and placement are the three breakdowns available in the live performance reports that one Claude marketplace plugin advertises for Facebook and Instagram advertising. The same listing says a user can find out where ads were rejected or cost more, and can have their Meta Pixel checked from Claude. All of these claims come from the listing for Meta Ads by OG: Facebook & Instagram Ads.